**Creating a workspace with one member through Terraform**

To create an Anthropic workspace and give it a single member as code, a user needs an Admin API key or, alternatively, an `org:admin` profile. With one of those credentials set up, the configuration to copy and run is the `quickstart` example in the Organization group of the Anthropic Terraform provider's repository, anthropics/terraform-provider-anthropic. Its path is `examples/organization/quickstart/`, which is separate from the Managed Agents example that shares the `quickstart` name.